**Using a checksum to skip duplicate uploads**

Ruben builds a music-sample library with a connector in Claude's Connectors Directory. To save storage, he wants to match each incoming file against existing ones by the checksum that Claude sends with it. His hex-encoded hashes never match, and he wonders whether he can trust the value at all.

In the experimental MCP extension `io.modelcontextprotocol/files` (MCP revision 2026-07-28), a file argument's `digest` is the SHA-256 of the bytes in base64url with no padding, which is why hex strings differ:

```json
"digest": {
  "algorithm": "sha-256",
  "value": "uU0nuZNNPgilLlLX2n2r-sSE7-N6U4D6ZVe-_rYh2sU"
}
```

His server should rely on `digest` only after verifying it against the bytes that it received. The same caution covers every field of the file argument, including `name`, `mimeType`, and `size`: none should be assumed correct. If he verifies the digest, he can add `digest` to the file object's `required`. Breaking changes to the extension are expected.